At a translation agency, each request pairs a fixed client glossary with a one-off paragraph that will never be sent again. The lead developer wants to name exactly which part of the request gets stored for reuse: the glossary.

Automatic prompt caching, the Claude API's recommended default, puts `cache_control` at the top level and caches the last cacheable block. When fine-grained control is needed, manual cache control is the alternative: `cache_control` goes on the specific content block. With the TypeScript SDK:

```typescript
const response = await client.messages.create({
  model: "claude-opus-5-6",
  max_tokens: 16000,
  system: [
    { type: "text", text: glossary, cache_control: { type: "ephemeral" } },
  ],
  messages: [{ role: "user", content: paragraph }],
});
```

Teams without such a precise requirement are better served by the top-level form. Either way, the glossary must not change by a single byte, because caching matches on the prefix.